**The zoom-mcp skill's advice on parsers**

The zoom-mcp skill, part of the partner-built Zoom plugin for Claude in anthropics/knowledge-work-plugins, gives a rule for anyone writing parsers for results from the Zoom MCP (Model Context Protocol) server, such as those returned by the semantic meeting search tool `search_meetings`. A parser should validate the live response shape that the server actually returns rather than rely on field names taken from older examples.